**Q: Our team loves taking shots at rivals in headlines. How does the marketing-claims-review skill suggest fixing that sort of copy?**

Copy that names a competitor or implies one is a comparative claim, and the skill, found in the product-legal plugin of Anthropic's claude-for-legal repository, gives it heightened scrutiny. It offers three fix patterns.

"Faster than Slack" can keep the name if you have head-to-head data you can defend. Otherwise, abstract it to "faster than legacy chat tools", which still needs substantiation.

"The only platform that does X" is false if anyone else does X. Use "The first platform to..." if that is true, or drop "only".

In place of "[Competitor] can't do this", show your own feature and let the viewer compare.

The skill also says to research the applicable comparative advertising rules for the relevant jurisdictions and media before clearing.